The need for quick information synthesis is an indicator, in Anthropic's customer support agent guide, that Claude should automate portions of a support process. Synthesis here means retrieving, processing, and combining information, and Claude can do this quickly across vast knowledge bases. Human agents facing the same question might need time to research it or to consult multiple sources before replying.